# What a Design System Is in Claude

A design system is the set of design decisions a company has made, recorded one time in a form that people and software can both reuse. In Claude, where the feature is in beta on Pro, Max, Ultra, Team and Enterprise plans and unavailable on Free, its job is to teach Claude a brand. After a team sets one up and shares it with the organization, the decks, designs and prototypes that people make with Claude can begin from the company's colors, type and components.

## Working without one

Claude needs no setup to turn a prompt into a good deck or screen. The limit is resemblance. Claude has not seen the brand, so it falls back on its own defaults, and the output does not look like it came from the company.

## What applies where

The parts of a design system do not all reach every kind of output.

| Part of the design system | Decks | Designs | Prototypes |
|---|---|---|---|
| Colors | Yes | Yes | Yes |
| Type styles | Yes | Yes | Yes |
| Fonts | Yes | Yes | Yes |

Designs and prototypes can additionally use the team's real components, on the condition that the design system includes them.

## Checking for a component

A finished design shows which component Claude chose. Select the part of the design in question. If it is a component from the design system, its outline has a different color, and the component's name appears in the Layers list.